A ferry operator's scheduler broke her personal timetable add-on for Claude with a last edit before vacation, and the coworkers she shared it with want yesterday's behavior back. The on-call developer tries a rollback, then a corrected upload. Both come back `403`.

This is expected from the Claude Enterprise Plugins API when a plugin's `owner.type` is `user`, meaning it lives in a member's personal marketplace. Uploading versions and choosing the served version (the one members receive) both return `403`. Only the owner can choose the served version, and she does it in claude.ai.

Some actions remain open. The developer can read the plugin's details and fetch a version's files from `GET /v1/organizations/plugins/{plugin_id}/versions/{version}/content` to find the fault. Deletion is also possible, but only if the plugin's marketplace has the `manual` source.